Each landscaping quote at a garden-design firm gets its own agent job, and the C# back office must show only the planting plans from one job. The developer has been sorting files by guessing from their names.

Claude Managed Agents (beta) scopes files to a session. Call `GET /v1/files` with `scope_id` (`ScopeID` in C# and Go, `scopeId` in Java, `scopeID` in PHP) set to the session ID. This filter requires the `managed-agents-2026-04-01` beta header, passed explicitly. The methods are:

- Go and C#: `client.Beta.Files.List()`
- Python, TypeScript and Ruby: `client.beta.files.list()`
- Java and Rust: `client.beta().files().list()`
- PHP: `$client->beta->files->list()`
- CLI: `ant beta:files list`

In Python, the header goes in `betas`:

```python
files = client.beta.files.list(
    scope_id="sesn_abc123",
    betas=["managed-agents-2026-04-01"],
)
```